# Questions about AI adoption at Dust and its customers

*How much do customer organizations use Dust?*

Anthropic's case study of Dust, the European startup behind a shared workspace for building AI agents, reports an average of 70% weekly active usage across customer organizations. It credits use cases like deep research and workflow orchestration with helping Dust spread across teams. The same pattern appears inside Dust, where engineers treat their daily work as a testing ground for what the platform can bring to customers.

*Where does Claude Code fit into Dust's engineering?*

It reviews pull requests as a GitHub Action, converts well-scoped tasks into PRs that are ready for review, and serves as a day-to-day coding partner. A skill built by one Dust engineer lets Claude Code pull company context from Dust in the middle of a session.

*What share of Dust's code does AI write?*

The share was roughly 30% in early 2025. By the time of the case study it stood between 60% and 90%, depending on the engineer, and the transition had happened in weeks instead of months. Claude Code is one of the tools in this broader move.

*What has that done to the engineer's job?*

Stanislas Polu, Dust's co-founder and CTO, said: "The role of an engineer at Dust is evolving from writing code to directing, reviewing, and orchestrating AI-generated output." More attention goes to architecture, product judgment and quality. Polu also said the team was "still figuring out what it means to be a great engineer in this paradigm."